Picking the most promising option is a more focused job for Claude when a detailed evaluation of each option already exists. In that situation Claude reviews the finished analyses and judges which candidate looks strongest, with no need to start the comparison from nothing. That is the role of the aggregator, the final request in a parallelization workflow, which receives the output of the specialized sub-tasks that ran simultaneously before it.